# Comparison: fixing async tool errors with and without a message thread

In the Claude Messages API, a message thread begins with a create request and proceeds through continue requests. Several async tool repairs differ on a thread. Below, a running result is a `tool_result` with `status: "running"`, a late result follows an earlier result of the same call, and to replay means to send the conversation again in a new create request.

| Problem | Without a thread | On a message thread |
|---|---|---|
| Running or late result, but `tools` has no wait tool entry | Declare the wait tool in `tools` | Replay with the wait tool declared, since a continue request can't send `tools` |
| `tool_removal` withdrew the wait tool | End `messages` with a `system` message that holds the block below, placed after the last `user` message, and keep it on later requests | Send the block in the continue request that sends the result |
| `tool_addition` defined a custom tool named `wait` | Rename it in every defining block and earlier call, or remove the block if Claude never called it | Make the same edits, then replay |

The block that restores a withdrawn wait tool is:

```json
{ "type": "tool_addition", "tool": { "type": "tool_reference", "name": "wait" } }
```

It only references the wait tool's entry in `tools`, which must remain there. In the third row, add this block as well if a `tool_removal` block also withdrew the wait tool. Editing a `system` message that was already sent invalidates the prompt cache from that point and can fail the prefix check for later thinking blocks.

Threads also bring one more status code. Besides the 400 errors, a request that sends a result on a thread can receive a 404 `thread_not_found`.